A freelance translator named Tomás knows a publisher emailed him a revised deadline sometime last month, but he can't recall the subject line. Claude's Gmail connector lets him describe the message in plain language, and Claude searches for it and reads it. From there Claude can draft an answer, send it, reply in the thread, or forward the message to a colleague. By default, outside Auto mode, Claude asks for his approval before each send, reply, or forward. The connector also manages labels and threads and lists the drafts saved in his Gmail account. There is one limit to know: if the publisher put the new schedule in an attached file, Claude can see the attachment's metadata but cannot read its content through Gmail.